**Sending extra headers to an API from Claude Tag**

Some APIs require headers in addition to the credential. In Claude Tag's custom connector form, the place for them appears only after the admin sets **Credential type** to Bearer, and the field is called **Custom headers**. With any other credential type it isn't shown. The rest of the form consists of **Name**, which holds a label such as "Internal billing API", **Allowed websites** for the API's host, and the optional **Path prefixes**.